Priya, a tech lead at a game studio, reviews what her main agent's helpers are set up to do. She has been keeping a spreadsheet of each helper's model and prompt, and she is puzzled that some helpers never show up among her saved ones.

Claude Managed Agents (beta API) distinguishes two kinds in a `multiagent_20261001` configuration. Inline agents are not saved: they are defined when the agent spawns session threads or in a workflow run's plan. Predefined agents are saved agents.

For the saved kind, the session object from Create Session (`POST /v1/sessions`) can replace her spreadsheet. When `subagents` or `workflows` is enabled, its `predefined_agents` array holds full `agent` definitions with `id`, `name`, `description`, `execution_identity`, `mcp_servers`, `model`, `skills`, `system`, `tools` and `version`. The neighbouring `inline_agents` field tells her whether unsaved agents may be defined.